Where a Cowork session runs changes how firmly a Team plan's model restriction holds. In a remote session of Cowork, the Claude Desktop app's agentic-work tab, choosing an unlisted model is refused by a server-side check. In a session on the member's own machine, nothing past the model picker enforces the list. In both places the picker normally greys out or hides unlisted models. The restriction comes from the non-empty `availableModels` list in the organization's Claude Code server-managed settings, which claude.ai applies to Cowork on Team plans.